**Q: Do I have to choose a repo to start a Claude Code cloud session? I just want to try something from scratch.**

No, provided the session runs on an Anthropic-hosted environment. Claude Code 2.1.318 (November 4, 2026) added a No repository option for cloud sessions. Choose it and the cloud session starts without you picking a repository.

The condition to remember is the environment. The release added the option for cloud sessions on Anthropic-hosted environments, so select one of those when you want a session with no repository. If you recall needing to pick a repository first, the No repository option is what changed that in 2.1.318.